`workspace_id` and an organization-level credential, such as an `org:admin` login, don't go together in one `provider "anthropic"` block of Anthropic's beta Terraform provider on the Claude API. A single exception exists, starting with provider 0.2.0: an API key that isn't scoped to any workspace may be used with `workspace_id`, and it then acts in the workspace named there. Admin API keys are outside that exception.